The `cold-start-interview` skill in Anthropic's ai-governance-legal plugin (claude-for-legal repository) opens with a "fork-first" preamble of 3-4 short lines, asking the user to pick quick or full setup before anything else. The quick option takes 2 minutes. It captures the user's role, practice setting and applicable AI regulatory regimes (EU AI Act, NIST, state AI laws). It also supplies working defaults for use-case triage thresholds, AI impact assessment (AIA) format and vendor AI positions.